A small studio maintains a recipe-sharing web app and wants an agent to fix reported bugs: read the code, make a change, and put it up for human review. Until now, an engineer has pasted files into a chat window and copied the patches back by hand.

Claude Managed Agents (beta) offers two pieces for GitHub work, and they complement each other. The first is mounting: a `github_repository` entry in the session's `resources` clones the repository into the session sandbox, so the agent has the files to work on. The second is the GitHub MCP (Model Context Protocol) server, which the agent definition declares under `mcp_servers` and exposes through an `mcp_toolset` entry in `tools`. That connection is for making pull requests.

The recipe team uses both. The mount is configured when each session is created, and the MCP server is configured earlier, when the agent is created.